**Does Anthropic admit that retiring Claude models has costs?**

*Honestly, I'm attached to the older Claude model my writing tool uses. It feels like retirements get treated as pure upside.*

Anthropic names three downsides openly. People who value a particular model have to migrate to new versions. Researchers lose access to models they need for ongoing and comparative studies. Retirement also introduces risks related to safety and to model welfare. To soften these effects, Anthropic has committed to preserving model weights for the long term, along with other measures, described at https://www.anthropic.com/research/deprecation-commitments. It also hopes to make past models publicly available again at some point. That is a hope with no date attached, so plan to migrate your tool before its model's retirement date.